**Capping conversation turns in a workflow run**

A GitHub Actions workflow can limit how many conversation turns Claude Code takes. The limit is written as a CLI flag followed by a number, and it is placed with the other flags in `claude_args`. A cap of five turns reads as follows:

```yaml
claude_args: |
  --allowedTools "Bash(git:*),Read,Glob,Grep"
  --max-turns 5
```

This fragment sits under `with:` in a step that uses the Claude Code Base Action (`anthropics/claude-code-base-action@beta`), and the flag that sets the cap is `--max-turns`.